**Q: Our company has two Anthropic organizations, and we'd like both to use the same encryption key. Is tagging the key with one organization's ID enough?**

One ID isn't enough. On Claude Platform and Claude Enterprise, a customer-managed encryption key (CMEK) that is shared between organizations carries the ID of each organization using it. For your two organizations, both IDs go on the key.

The Anthropic organization ID is what links a key to an organization. Depending on the key management service, it's recorded as a key policy condition, a label, or a tag. A key without the organization's ID fails Anthropic's check when you click **Verify** (**Add** on Claude Enterprise).